`output_dtype="int8"` makes a supported Voyage AI embedding model return each embedding as a list of 1-byte signed integers between -128 and 127. Its unsigned counterpart, `output_dtype="uint8"`, also uses one byte per integer but covers 0 to 255. Both settings are forms of 8-bit quantization, meaning that the default 32-bit floating-point values are converted to lower precision. Compared with those floats, either one reduces storage, memory and costs by 4x.